**`anthropic.session.turn` and messages that arrive mid-turn**

An `anthropic.session.turn` span, which the Claude API emits in OpenTelemetry for a Managed Agents turn (the agent's work on a session thread for one trigger), ends early if the agent reads a new message while the turn is under way. A second turn then starts, with a span of its own. Threads that use async tools are the exception: there the new message becomes part of the current turn.